**Fork subagents (`subagent_type: "fork"`) in Claude Code**

Fork subagents, identified by `subagent_type: "fork"`, were turned on by default in `claude -p`, the Agent SDK, the desktop app and VS Code by Claude Code 2.1.302 (October 16, 2026). The terminal already had them on by default. One exception holds: `claude mcp serve` never offers them. An environment variable turns them off:

```bash
export CLAUDE_CODE_FORK_SUBAGENT=0
```